# Troubleshooting a new Docker Compose install of a Claude Enterprise MCP tunnel

Three deployment mistakes come from the directory name, `.env` and `docker-compose.yaml`.

**An existing stack's containers were replaced.** The host was already running a tunnel stack from a directory called `mcp-tunnel`, and the new install used a directory with that name too. Reusing the name replaces the earlier stack's containers and can overwrite its files. Give the new install a different install name.

**The tunnel domain is wrong, yet setup raised no objection.** The setup component, which can create the stack's certificates, has no way to detect an incorrect `TUNNEL_DOMAIN`. Have an Owner open the tunnel's page in claude.ai and compare its ID and domain with `.env` (or with `values.yaml` in a Helm install). If this is another install of an existing tunnel, both values must be that tunnel's own.

**The forward proxy address is missing or incomplete.** This entry applies only to networks that have a forward proxy; other networks make none of these edits. Check three things:

1. The variable is `HTTPS_PROXY`, and `HTTP_PROXY` is not set.
2. The address starts with `http://`.
3. Both the tunnel client and the setup component receive it.

The third point is easy to miss because the services start out differently. `tunnel-client` has an `environment` key that already holds `TUNNEL_ID`, so it takes one more line. `setup` has no such key, so you add one:

```yaml
  setup:
    environment:
      HTTPS_PROXY: http://proxy.example.corp:3128

  tunnel-client:
    environment:
      TUNNEL_ID: ${TUNNEL_ID:?}
      HTTPS_PROXY: http://proxy.example.corp:3128
```

If you deleted `setup` because you supply your own server certificate, only the `tunnel-client` edit remains.